A Claude Managed Agents session that goes idle after the agent calls an MCP tool, reporting `session.status_idle` with a `stop_reason.type` of `requires_action`, can be waiting for you to approve the call. Sending a `user.tool_confirmation` event ends that pause. This behavior comes from the `always_ask` permission policy, which MCP toolsets have unless you configure something else. Async tools differ: the idle event might not be emitted, and just the affected call is held.